# How to start every conversation at a chosen model and effort in Claude Desktop on 3P

These steps apply to Claude Desktop on 3P (third-party), version 2.110.0 or later, where both effort-related keys below became available.

**1. Decide the default model.** The default is the first entry of `inferenceModels`, the managed model list. If you leave that list unset, the default is whichever model comes first in the picker.

**2. Set its starting effort.** `defaultModelEffort` ("Default model effort") replaces Anthropic's recommended level for the default model. It accepts `low`, `medium`, `high`, `xhigh`, or `max`.

**3. Make the start point stick.** A user who has picked an effort level for that model keeps it, despite `defaultModelEffort`, unless you also turn on `alwaysStartWithDefaultModel` ("Always start with the default model"). With this boolean on, each new conversation or task opens on the default model and effort, not on what the user last chose. It sets a starting point only, and users can change both model and effort afterward.

The three keys together, written as JSON:

```json
{
  "inferenceModels": ["claude-sonnet-5", "claude-opus-4-8"],
  "defaultModelEffort": "medium",
  "alwaysStartWithDefaultModel": true
}
```

Here new conversations and tasks open on `claude-sonnet-5` with `medium` as the configured effort.

**4. Check that the level exists for the model.** When the default model does not offer the level you named, the app moves down to the nearest lower level. If there is no lower one, it uses the model's lowest level.

**5. Check Code separately.** In Code, two Claude Code settings outrank `defaultModelEffort`: the `CLAUDE_CODE_EFFORT_LEVEL` environment variable and `effortLevel` in Claude Code's settings. If a Code session starts at an unexpected level, look at those two first.